An IT administrator named Helen supports a mixed team: designers on Macs, two engineers on Linux and an accountant on Windows. All of them want a local tool connected to Claude, and each one asks her where the setting lives on their machine.

Claude for Desktop reads its Model Context Protocol (MCP) server settings from `claude_desktop_config.json`, and the location depends on the operating system:

- macOS: `~/Library/Application Support/Claude/claude_desktop_config.json`
- Linux: `~/.config/Claude/claude_desktop_config.json`
- Windows, in PowerShell notation: `$env:AppData\Claude\claude_desktop_config.json`

For colleagues with VS Code, Helen hands out one command per platform:

```bash
# Linux
code ~/.config/Claude/claude_desktop_config.json
# macOS
code ~/Library/Application\ Support/Claude/claude_desktop_config.json
```

```powershell
code $env:AppData\Claude\claude_desktop_config.json
```

In the macOS shell command, the space in `Application Support` is written with a backslash. She also reminds everyone to create the file if it isn't there yet.